To display Zoom video frames in a WPF image when the frame event may arrive from a native background thread, the consumer has to get the update onto the UI thread. The partner-built Zoom plugin's Video SDK Windows guide handles the wrapper's `VideoFrameReceived` event in one of two ways. It either assigns `image.Source = e.Frame` directly or defers the assignment like this:

```csharp
Dispatcher.BeginInvoke(new Action(() => image.Source = e.Frame));
```

The deferred form is used whenever the test `Dispatcher.CheckAccess()` returns false.